**First time wiring MCP into Claude Managed Agents. I put a URL in `mcp_servers`. Is anything else needed before the agent has those tools?**

One more piece: a toolset entry that points at the server. In Claude Managed Agents (beta), the `mcp_servers` entry declares the server with `"type": "url"`, a `name` and a `url`. An `mcp_toolset` entry in `tools` then refers to it through `mcp_server_name`, which repeats that name. In Python:

```python
research_agent = client.beta.agents.create(
    name="researcher",
    model="claude-haiku-5-5",
    mcp_servers=[
        {"type": "url", "name": "github", "url": "https://api.githubcopilot.com/mcp/"},
    ],
    tools=[{"type": "mcp_toolset", "mcp_server_name": "github"}],
)
```

Here `"github"` links the two entries. Authentication is separate from the agent definition: the credential for the server lives in a vault, whose ID you pass in `vault_ids` when you create the session.